**`user.define_outcome` in `initial_events`**

`user.define_outcome` is the Claude Managed Agents event that has a session's work graded against a rubric. It can go in `initial_events`, the array of events that seeds a session on `sessions.create`, so grading is set up in the call that starts the session. Two conditions apply: the event must include a rubric, and a create call may carry only one such event. Using `initial_events` requires the `managed-agents-2026-04-01` beta header and, for Python, `anthropic>=0.118.0`.